Four states describe how a plant's system is reached: `live (supported)`, `live (custom)`, `file` and `none`. One of them is recorded, with the system's name, under the profile's `### Systems` heading for each of four categories: ERP/invoicing, design/CAD, maintenance/CMMS and documents/mail. The user types what they run in reply to open questions that suggest no product, and may answer with any name or with nothing. Only reachability and shape are checked, without pulling business data. This interview is the first step of `onboarding` in the Claude for Manufacturing plugin.